Scoring the environment instead of the agent is what happens when a verdict can change with the clock, with files seeded beforehand, or with the host repository's state. A verdict is also suspect when it comes from some artifact other than the one the Claude agent writes. Before round 1, `/claude-api hillclimb` has the developer rule out both problems for each grader that a gate relies on. A grader swayed by such outside conditions is said to escape its fixture.